**Q: Puzzled here. We deployed Claude Code's `settings-hipaa.json`, and `curl -I` to our Git host gets a response from the sandbox, yet `git` can't sign in to a private repo. Why would one work and not the other?**

The two test different things. Under the example file from the anthropics/claude-code repository, a command such as

```
curl -I https://github.example.com
```

(with your own Git host substituted) shows reach only: it gets a response because the host is listed in `sandbox.network.allowedDomains`. Signing in needs credentials, and the file hides several from sandboxed commands: SSH keys, `~/.git-credentials`, `~/.netrc`, the GitHub token variables, and the `gh` configuration. For that reason `git` against a private repository can still fail to sign in after the curl check passes.